When relayed text seems to have no effect on Claude Opus 5.6 in an agentic loop, the missing piece may be a line that says what the text is. A bare decision or handoff note sent after `tool_result` blocks might be ignored by this model. The origin of the text determines the opener: the user's words start with "The user sent the following message while you were working." and application text starts with "This app received the following while you were working." The opener goes first in the mid-conversation system message, the `"role": "system"` entry in the Claude Messages API.